**How quickly Claude Tag stops sending a deleted credential**

Within about a minute of a credential being removed from a Bundle, Claude Tag ceases to send it. The access to hosts that came with the credential goes away too, and there is no way to reverse the removal. The service that the secret is for is a separate matter, because removing the credential from the Bundle does not revoke the secret there. The beta API operation is Delete Bundle Credential:

```
DELETE /v1/organizations/claude_tag/bundles/{bundle_id}/credentials/{credential_id}
```